Anthropic holds no copy of a customer's key under Claude's customer-managed encryption keys (CMEK), so it has nothing to restore from if the key is lost. Three actions in your key management service (KMS) put the protected data beyond Anthropic's recovery: deleting the key, scheduling its deletion, and destroying its key material. Disabling the key is different, since a disabled key can be re-enabled.